The regulatory-legal cold-start-interview skill in Anthropic's claude-for-legal repository has a branch for users in government, legal aid or a clinic. It asks them about their supervision structure and any restrictions on their practice. For escalation, it substitutes the supervision chain used in that setting, such as a supervising attorney, director or oversight committee. The skill's instruction reads: "Keep the structure, relabel the roles."